**Q: I used `tool_choice` `any` together with `strict: true` to get well-formed arguments. On Claude Opus 5.5 I have to use `auto`. Do I lose schema validity?**

You keep it for completed tool calls. With `tool_choice: {"type": "auto"}`, setting `strict: true` on the tool keeps its arguments valid against the tool's schema when the response's `stop_reason` is `tool_use`. Check for that stop reason before relying on the arguments.

The part you lose is the forced call. Pairing `any` with `strict: true` applies only on models that support forced tool use, such as Claude Opus 5 and Claude Fable 5. Claude Opus 5.5 returns a 400 for `any`. Since `auto` doesn't guarantee a call, request the tool in your prompt and retry when no call comes back.